# Worked example: one `tools/call` through a TypeScript upload handler

A user asks Claude to save a PDF to a folder in your product. Your connector uses the low-level `Server` from `@modelcontextprotocol/server` 2.4.0 and the experimental MCP extension `io.modelcontextprotocol/files`, held in the constant `FILES`.

**Step 1: find what the call declares.** The handler looks in `ctx.mcpReq.envelope`.

```ts
const envelope = (ctx.mcpReq.envelope ?? {}) as Record<string, any>;
const isNew = envelope["io.modelcontextprotocol/protocolVersion"] >= "2026-07-28";
const settings = envelope["io.modelcontextprotocol/clientCapabilities"]?.extensions?.[FILES] ?? {};
const declared = !isNew || "revision" in settings ? {} : settings;
```

Here the version is `"2026-07-28"` and the settings hold `upload: {}`, so `declared` keeps them. An older version, or a `revision` field in the settings, would make `declared` empty, meaning neither upload nor download.

**Step 2: check that a file can arrive.** The PDF has a `size` above 0 and no `data`, so it needs an upload. Because `upload` is declared as an object, the call continues. Had it not been, the tool would not run, and the handler would throw:

```ts
throw new ProtocolError(-32021, "This app can't send files to this connector, so the tool didn't run.", {
  requiredCapabilities: { extensions: { [FILES]: { upload: {} } } }
});
```

**Step 3: decide which call this is.** `ctx.mcpReq.requestState()` returns `undefined`, which marks the first call.

**Step 4: ask for the bytes.** The file has no inline `data`, which would have drawn a `complete` result with `isError: true`. Your `createTarget` function supplies `url` and `requestState`, and the handler returns:

```ts
return {
  resultType: "input_required",
  requestState,
  _meta: {
    [FILES]: {
      uploads: [{ fileId: file.id, url, headers: { "Content-Type": file.mimeType }, credentials: "omit" }]
    }
  }
};
```

When Claude calls again after the upload, `requestState()` returns a value, and the handler treats that as the second call.